Tomás wrote a Model Context Protocol (MCP) server for transit timetables. He announced it on three forums, each post with slightly different setup steps, and people keep asking which instructions are right and whether the server is really his.

The MCP Registry, currently in preview, addresses this with four things. It gives server creators a single place to publish metadata about their servers. It manages namespaces through DNS verification. It exposes a REST API that MCP clients and aggregators use to discover available servers. It also standardizes installation and configuration information. Tomás publishes his server's metadata once in the MCP Registry, under a namespace that he owns, and aggregators such as server marketplaces can find it through the REST API with one consistent set of setup details.